The full string of a leaked secret is in front of an Owner at a language-learning app, pasted by a contractor into a public issue tracker. It belongs to the MCP tunnel that connects Claude Enterprise to the lesson database, and the Owner has to disable that one credential.

On the tunnel's page, reached from **Organization settings > Tunnels** in claude.ai, tokens appear under **Setup tokens** or **Connect tokens** with a partial **Token** value. The Owner finds the entry whose partial value matches the leaked string, opens its three-dot menu, and selects **Revoke**. If it is a connect token, each cluster or host using it disconnects until it gets a new one.

Should the revoke fail twice, the team moves to the procedure for responding to a compromised MCP tunnel. Otherwise the leak response continues with the check of certificates and tokens.